Marcus, a sales manager, relies on a Monday summary that Claude prepares on a schedule. One week it never arrived, and he learned days later that his admin had switched the capability off. Another time, a job that Claude set up for him was saved without access to his calendar tool.

Both jobs are scheduled tasks in Claude Code on the web, and Claude Code 2.1.359 (January 5, 2027) improved both situations. Scheduled task notifications can also tell you when a setting, such as your admin turning off scheduled tasks, keeps yours from running. And when Claude creates a scheduled task in a session and it is saved without the connectors Claude wanted for it, a card often offers to add them.

Marcus watches for that card after Claude creates a task. It appears often but not always, so a missing card doesn't prove that the connectors are there.